A deleted Claude Tag Bundle credential is gone permanently. The Claude Tag API (beta, Claude Enterprise organizations only) offers no way to undo the deletion. A Bundle credential holds the secret that lets Claude work with an outside service from Slack, and restoring that access means adding the credential again. Doing so requires a copy of the secret that you kept yourself, since the API's responses never include it.